# Five Mistaken Beliefs About Speeding Up Claude API Agents

**"A tool can never start until the response is complete."** In a streamed response, each tool call closes with its own `content_block_stop` event, and an independent, read-only tool can be launched at that point. Validate the parsed input against the tool's schema first. If the response then ends with any stop reason other than `tool_use`, throw the result away.

**"If early launch works for lookups, it works for writes."** It is limited to read-only tools. The usual rule is to check the stop reason before running anything, and early launch deliberately breaks that rule because the stop reason has not arrived yet.

**"Prefetching has no downside."** Prefetching means running a task's predictable first tool calls before the first model call and putting the results in the first user turn. Those results add input tokens to the calls that remain, and the first call may think before it outputs anything. Measure the typical wait and the slow tail, plus time to first visible output if anyone waits on it.

**"Compaction always pauses the user."** Compaction replaces older turns with a model-written summary. When a token threshold triggers it, the request that crosses the threshold writes the summary first and is delayed. Where an on-demand form is offered, a separate background request, sent while room remains, returns the summary and no turn waits.

**"Subagents should copy the main agent's settings."** A subagent is a separate request that handles one subtask. Its model and effort are a separate choice, matched to that subtask. Judge the choice on the whole task's seconds, quality and cost rather than the subagent's own, and remember that a cost limit covers the main agent and subagents together.